A home-grown certificate dashboard at a furniture-assembly marketplace has a column for algorithm, filled in by hand. The developer adding the Claude connection to it typed "RSA?" as a placeholder for the issuing authority that was generated during installation.

The connection is an MCP tunnel in Claude Enterprise, and its stack includes a setup component that can create a certificate authority (CA). In release 3.0.0, published on December 15, 2026, a CA created by the setup component used ECDSA P-384. That value replaces the placeholder.

The statement covers a CA that the setup component itself created, so the dashboard entry should say so. The setup component in that release ran from the proxy image, `tunnel-gateway` `v1.0.0`. On an install made with `helm`, running `helm list -n mcp-tunnel` confirms that the chart version is 3.0.0.